`reverts_to` and `spend_limit_increase_request_id` are read-only attributes in the `auto_raise` block of the Anthropic Terraform provider's `anthropic_beta_spend_limit` resource, the block that describes an automatic raise on a member's per-user limit. `reverts_to` says what the revert does: restore the member's earlier per-user amount, or remove this limit so that an inherited one applies again. `spend_limit_increase_request_id` is the tagged ID (`slir_...`) of the spend-limit increase request whose automatic approval set the limit.